Before any work on a device or drug protocol begins, the user is supposed to see a welcome message and give a yes/no confirmation that they are ready, and Claude is told to wait for that reply. Once it arrives, the instructions send Claude straight into the full workflow logic, where the subskills, which are the individual steps, run sequentially. This opening order is the "SIMPLE START" rule, marked as critical in the orchestrator of the clinical-trial-protocol-skill from Anthropic's Life Sciences Marketplace for Claude Code.